**Disabling thinking on Claude Opus 5**

This request setting turns thinking off:

```
thinking: {"type": "disabled"}
```

Claude Opus 5 allows it only when effort, the model's primary steering control, is `high` or below, meaning `low`, `medium`, or `high`. Combining the setting with effort `xhigh` or `max` returns a 400 error. The restriction is a breaking change from Claude Opus 4.8.